Ibrahim, a platform engineer, wrote his own approval service to decide which actions Claude Code may take in his pipeline. The service's logs show that it approved a file edit, yet the edit never happened. Claude Code reported:

```text
Permission prompt tool returned an invalid result. Expected a single text block param with type="text" and a string text value.
```

His service is the permission prompt tool, the tool passed to Claude Code's `--permission-prompt-tool` flag to allow or deny tool calls. The error means the tool returned an answer that Claude Code couldn't read. When that happens, the tool call waiting on the answer doesn't run, even if the answer allowed it.

The problem is the form of the reply. Ibrahim needs to return one text block whose text is `{"behavior": "allow"}` or `{"behavior": "deny", "message": "<reason>"}`, with no `structuredContent`.